Three scripts at a bike-share repair service call the Claude API, and all three were set up by a mechanic-turned-developer who is being taken off the project on Monday. The team lead needs to predict which scripts will break.

On Claude Platform, the outcome depends on each key's type. A workspace is a division of an organization with its own members, keys and limits, and removing a person from one has these effects:

- **Personal key:** it stops working in that workspace shortly after its user is removed.
- **Key in the Claude Code workspace:** it is bound to the member who created it and stops working when that member is removed.
- **Workspace key:** this legacy type has no owner and continues to work.

The lead should replace any personal key that a script uses before Monday. Any workspace key that the developer knows will remain valid after the removal.